A support manager at a newly opened online furniture shop wants training examples for a help assistant. The shop has had too few customer conversations to supply any, so she has a description of what she needs and nothing else.

Invent, a feature of the Adaption plugin in the Claude marketplace, fits this case. It generates synthetic datasets from a natural language description, and it needs no seed data, meaning no starting examples. Her lack of existing conversations therefore doesn't block her.

After connecting Claude to her Adaption account, she describes the dataset in plain words. The plugin's listing gives this example prompt: "Generate 1,000 customer service examples with Invent". Generation is one of the operations that spend credits, and it supports an estimate mode, so Claude can show her the cost before the generation launches.